Optimistic concurrency is the mode that a Claude Managed Agents agent update uses when the request includes `version`. If the supplied version doesn't match, the update fails with a 409 error. On July 22, 2026, the field became optional. An update that leaves `version` out is applied unconditionally, so the version check protects only those requests that supply it.